Agents at a travel agency will sign in with their Zoom accounts to use an internal tool built on Zoom Contact Center. The freelancer building it, Mei, wonders which setting holds the address that the sign-in returns to. The Contact Center environment variable reference in the Zoom plugin (part of Anthropic's knowledge-work-plugins repository) gives the answer: `ZOOM_REDIRECT_URI`.

This variable holds the OAuth callback URL, meaning the address used at the end of the authorization step. The reference lists it as needed for the user OAuth flow, which is the flow Mei is building because her users authorize the app themselves. To find the value, she goes to Zoom Marketplace -> OAuth redirect/allow list. She then stores it under `ZOOM_REDIRECT_URI` in her `.env` file, next to `ZOOM_CLIENT_ID` and `ZOOM_CLIENT_SECRET`, which API/OAuth integrations require.